Is the replacement project shielded from real traffic until you finish testing it? Not in a no-gap Docker Compose change to a Claude Enterprise MCP tunnel. Members can be served by the second Compose project before your first test tool call from Claude, and from then on a call may go to the old project or the new one. The trigger is the connection of the new tunnel client, which this command starts, with `NEW` holding the second project's name:

```bash
docker compose -p "${NEW:?}" up -d && sleep 5 && docker compose -p "$NEW" logs tunnel-client
```